An IT administrator at an engineering firm stores documents in deeply nested folders. His Terraform lookup reaches into every subfolder, while he cares only about what sits directly in the top one.

The control is `depth`, a Number inside the `find_one_by` attribute of the `anthropic_beta_bedrock_memory` data source in the Anthropic Terraform provider (public beta). Memories are text documents at paths inside a memory store, and `path_prefix` restricts a listing to paths that start with a given prefix. `depth` sets how far below that prefix to list. It defaults to `0`, which lists every memory below the prefix. Passing `1` lists only the direct children, and deeper memories are then grouped into `memory_prefix` items.

```hcl
data "anthropic_beta_bedrock_memory" "top" {
  memory_store_id = "memstore_..."
  find_one_by = {
    path_prefix = "/notes/"
    depth       = 1
  }
}
```